Charges that appear on an organization's account after someone tried a pre-launch app on Claude Platform are expected. In Linked billing, a beta feature, the requests that a developer bills to a linked organization cost real money even during testing, just as they would for an ordinary customer. Whoever links before the app goes live must pick a monthly limit no higher than $50 USD, which is called the spend cap.